The two-person IT team at a city aquarium runs scheduled scripts and nothing that accepts incoming traffic. Asked both to block unapproved models in the aquarium's Claude Enterprise organization and to export past chats, one of them wonders whether scripts alone will do.

Scripts suit the export. With the Compliance API, the organization's own code makes requests to Anthropic's API and retrieves records after the fact. Blocking reverses the direction. Inference hooks need an AI security server, an HTTPS service that Anthropic calls before inference runs and that answers with an allow or deny verdict. A model allowlist is one rule that such a server can enforce. Either the aquarium or its security vendor may operate the server, and it has to respond within the verdict timeout, 5 seconds by default. Someone with the Owner or Primary owner role then configures the endpoint in claude.ai.